**An injected `NO_PROXY` keeps the Claude apps gateway in default proxy behavior**

If your platform adds `NO_PROXY` or `no_proxy` to pods, a Claude apps gateway won't switch to handing its proxy unresolved hostnames until you override both with an empty value on the gateway container. A missing proxy variable (neither `HTTPS_PROXY` nor `HTTP_PROXY`) also blocks the switch, as does having `CLAUDE_GATEWAY_ALLOW_LOOPBACK` turned on. All three requirements must hold together for proxy-only egress, which needs v2.1.277 or later and a proxy allowlist no looser than the gateway's address check.

```bash
export NO_PROXY=
export no_proxy=
```